`/v1/organizations/workspaces/{workspace_id}/rate_limits` is the Claude Rate Limits API endpoint for a single workspace, and it requires Admin API credentials. It returns the workspace's overrides, which are limit values stored on the workspace itself. By default the response contains nothing else. Adding the query parameter `include_inherited=true` extends it with the values that the workspace inherits from the organization.